**Choosing the ID of a Claude Code conversation**

Sometimes you want a Claude Code conversation to carry an ID that you supply. You can hand it one at launch, provided the ID is a valid UUID such as `550e8400-e29b-41d4-a716-446655440000`. The command-line flag that takes it is `--session-id`, and the conversation then uses that specific ID. Written out in full, the command is `claude --session-id "550e8400-e29b-41d4-a716-446655440000"`. A value that isn't a UUID doesn't meet the flag's requirement.